**Model IDs for a two-tier research setup in Managed Agents, Python?**

The example for Claude Managed Agents (beta) puts the "Web researcher" worker on Claude Haiku 5.5 and the "Research lead", which plans and synthesizes, on Claude Opus 5.6. Create both with `client.beta.agents.create(...)`, starting with the worker, because the lead's roster of delegable agents references `worker.id`.

```python
worker = client.beta.agents.create(
    name="Web researcher",
    model="claude-haiku-5-5",
    system="Answer exactly the question you are given.",
)
lead = client.beta.agents.create(
    name="Research lead",
    model="claude-opus-5-6",
    system="Plan the work. Delegate each independent, reading-heavy question to Web researcher.",
    multiagent={"type": "multiagent_20261001",
                "subagents": {"type": "enabled",
                              "predefined_agents": [worker.id, {"type": "self"}]}},
)
```

The snippet shortens the prompts and omits `description`, `tools` and the `workflows` settings. The worker's tokens are billed at its own model's rates. Claude Sonnet 5.6 is the alternative when the worker needs more judgment.